How a Plugin in a Claude Enterprise organization gets new versions depends on where it comes from. If it is synchronized from a repository, that repository supplies the versions and file uploads are not accepted. Uploading files with the Claude Plugins API's Create Plugin Version call (`POST /v1/organizations/plugins/{plugin_id}/versions`) works only when the Plugin sits in a `manual` marketplace. Claude Platform (Claude Console) organizations and organizations with HIPAA readiness on cannot use the Plugins API.